**Q: I manage a mixed fleet with some Linux machines. Is `disableAutoUpdates` enough to freeze the Claude Desktop version everywhere?**

On Linux it isn't enough alone. In Claude Desktop on third-party (3P), setting `disableAutoUpdates` to `true` in managed configuration stops the app's requests to Anthropic's update feed and its downloads of new builds.

Linux devices have a second update path through `apt`, and no managed-configuration key turns that off. You handle it on the device: keep Anthropic's apt repository off each Linux machine, in addition to setting the key.